Field technicians at an appliance repair company join calls with the office from their phones, through a web page. They keep tapping buttons to share their screen or change their background, and nothing works.

Those features are absent on mobile browsers in the Zoom Meeting SDK Web. Four are not supported there: sending a screen share, virtual backgrounds, whiteboard editing and remote control. The troubleshooting guide in the partner-built Zoom plugin recommends detecting mobile devices and adjusting the interface, hiding the buttons for unsupported features.

```javascript
const isMobile = /iPhone|iPad|iPod|Android/i.test(navigator.userAgent);
if (isMobile) {
  // Hide unsupported feature buttons
}
```

The test matches iPhone, iPad, iPod and Android in the browser's user agent string, so the company's developer can remove those four controls for the technicians.